Shortcut, the AI-powered spreadsheet tool from Fundamental Research Labs, scaled from a consumer app to more than 100,000 users at more than 1,000 companies, according to Anthropic's case study of the product. The case study lists the kinds of users it reached: consumers, ad agencies, hedge funds, and management consulting firms.